Claude Opus 5.5 and Claude Sonnet 5.5 are the two models whose progress updates, the short notes that Claude writes between tool calls, can be shown on every platform in the beta. The two narrowest platforms add little to this pair. Microsoft Foundry (hosted on Azure) adds only Claude Sonnet 5.6. Amazon Bedrock, as opposed to Amazon Bedrock (bedrock-runtime), adds only Claude Fable 5.1, Claude Mythos 5.1 and Claude Fable 5. The feature works through the Messages API and needs the `thinking-display-updates-2026-08-18` beta.